**Q: Prompt evaluation vs. prompt engineering: same thing?**

They are two connected activities. Prompt evaluation is the automated testing of prompts, while prompt engineering is the work of improving a prompt you have written so that its outputs become more reliable and higher in quality. Claude Academy's course Claude with Google Cloud's Vertex AI presents evaluation as the activity that leads into engineering practices, such as structuring a prompt with XML tags. In practice, you test your Claude prompt automatically and get scores. You then apply a technique like XML structuring and run the evaluation again to check whether the results actually improved.